A garden-design planner opens each project on Claude Fable 5.2 for the tricky layout work, then hands follow-up questions about watering and pruning to Claude Opus 5.5. Its developer is about to write a filter that scrubs the first model's reasoning from the history, fearing a rejected request or a charge for unusable content.

The Messages API already handles this. Claude Opus 5.5 can't read Claude Fable 5.2's thinking blocks, the content blocks that hold the model's reasoning. The API removes them before Claude Opus 5.5 receives the conversation, the request succeeds, and the removed blocks aren't billed. Text and tool calls stay in place.

Two effects need planning. Every turn after the handoff runs without Claude Fable 5.2's reasoning, so only what appeared in text or tool calls remains available. The first turn on `claude-opus-5-5` also comes with higher cost and latency.